**`console.log()` in STDIO-based TypeScript MCP servers**

`console.log()` writes to standard output (stdout) by default, and for that reason it must never be used in a STDIO-based Model Context Protocol (MCP) server written in TypeScript. Anything such a server writes to stdout corrupts its JSON-RPC messages and breaks the server. Even a harmless-looking startup message is a bug here:

```javascript
// ❌ Bad (STDIO)
console.log("Server started");
```

The prohibition concerns the STDIO transport. An HTTP-based MCP server can log to standard output without trouble.